# Questions about Claude Code's exit prompts in a worktree

These answers apply to an interactive Claude Code session in a git worktree (a separate checkout with its own branch) that Claude created with git.

**Why did my worktree disappear without a prompt?**
It was clean, meaning it had no changed or untracked files, no uncommitted work in checked-out submodules and no new commits. Claude removes a clean worktree and its branch automatically.

**Why was I asked about a clean worktree?**
Claude asks first if you named the session, or if you resumed it in an existing worktree on v2.1.359 or later.

**The prompt says something couldn't be checked. What happened?**
Claude Code couldn't count the worktree's changes or couldn't inspect its submodule checkouts. With the state unverified, it leaves the choice to you rather than removing the worktree, and it names the item it couldn't check.

**I switched the worktree to another branch and committed there. Does removal delete those commits?**
No. When the worktree is on a branch other than its own and that branch has commits past the worktree's starting commit, Claude prompts you to keep or remove the worktree, and the other branch survives with its commits under either answer. Removal deletes the directory and the worktree's own branch, the one Claude created with it, named `worktree-<name>` by default.

**I chose removal, so why is the directory still there?**
One cause is that Claude Code found another session in the worktree. The worktree and branch then stay regardless of your answer, and the `Worktree kept at` message is the one to follow.